**Which claude.ai Project wins when several are named**

An organization's default in `attributionProjectPolicy` is the last fallback for Claude Code usage reports. A valid `attributionProject` in the highest-precedence settings file that sets the key outranks it. Above that sits a Project chosen with `/project`, which counts only if no administrator put `attributionProject` in managed settings. The `CLAUDE_CODE_ATTRIBUTION_PROJECT` environment variable ranks higher still. At the top is the server-assigned Project of a Remote Control session that runs a Project's thread. This five-step source order covers every session except cloud sessions, and Claude Code sends the first valid value from the top.